**Q: Our Linked billing client ID shows up in the URL when we redirect customers to approve. Did we just leak a secret?**

No. The client ID of an OAuth app for Linked billing, the Claude API beta where customers pay for usage through their own Claude organization, is a public value. Seeing it in that redirect is expected: it travels with every request to `auth.claude.com`, which is Anthropic's authorization server, and the redirect to the approval page is one of those requests.

You can recognize it by the prefix `clid_`. To find yours, open the app's page in the Claude Console and copy the **Client ID** at the top. Proving that a request comes from your app is the job of client authentication, a separate setting.